"Chunking" is what the Claude API does to document contents once citations, the feature that ties claims to supporting passages, is enabled. The chunks set the minimum granularity of any possible citation. With sentence chunking, for example, Claude can cite one sentence by itself. It can also chain multiple consecutive sentences together, which lets a citation cover a paragraph or a longer passage.